**Legal-entity and size checks in the cease-desist skill**

The legal-entity check in Anthropic's ip-legal cease-desist skill collects the recipient's exact corporate name, state or country of formation, registered agent and any `d/b/a` aliases. It draws on USPTO/EUIPO ownership records, state Secretary of State business searches and public company filings, and adds `[SME VERIFY]` when a source is unconfirmed. The size check gathers approximate headcount, revenue band if publicly known, funding for a startup and the parent company for a subsidiary, using public sources such as LinkedIn, press, Crunchbase and SEC filings. If size can't be determined, the skill calls for an honest flag.